**How a definition gets into the conversation mid-task**

Partway through a conversation, Claude may gain a tool definition that was absent at the start. The Claude API had excluded it from the system-prompt prefix because it carried `defer_loading: true`. After Claude finds the tool through tool search (Claude 4.5 and later models), the API adds a small pointer inline in the conversation and swaps it for the complete definition before Claude reads it. That inline pointer is the `tool_reference` block.